Running out of tokens, an LLM being down for a while, and wanting a different AI provider are all reasons someone might need to move their work elsewhere or come back to it later. The Meko plugin in the Claude marketplace cites these three cases for one of its features: context can be resumed after time has passed or carried to another large language model or development environment (IDE), so the work continues from the point where it stopped.